**Q: `Write` and `Edit` are on "Always ask" in our Claude Desktop policy, so no file changes without approval, right?**

Not quite. When `builtinToolPolicy`, the per-tool approval key for third-party deployments, has `ask` on just those two tools, Claude's shell commands can still modify files with no prompt. Add `Bash`:

```json
{
  "builtinToolPolicy": {
    "Write": "ask",
    "Edit": "ask",
    "Bash": "ask"
  }
}
```

Each matching call then needs a user's approval. Think about unattended work before you deploy this: a scheduled task in the Claude tab skips calls that are still unapproved after two hours. A task that depends on these tools needs someone to answer its prompts within that time.